# How to list connectors with readable labels and user counts

This procedure uses the Claude API's Get Connector Usage endpoint. It needs a Claude Enterprise plan and an API key with the `read:analytics` scope.

**1. Request a day.** The `anthropic-version` header may be sent but is not required.

```
GET /v1/organizations/analytics/connectors?date=2026-07-15
```

The rows arrive in `data` as `AnalyticsConnectorActivity` objects, each describing one connector's usage by product, user, credential type and tool call.

**2. Key on `connector_name`.** This field is the stable key that sorting and pagination use. On some rows it contains an opaque connector id instead of a readable name.

**3. Label with `connector_display_name`, then fall back.** For rows with an opaque id, this field supplies a human-readable name, looked up at request time among the organization's connectors, including removed ones. It is null in three cases: `connector_name` is already readable, the id matches none of the organization's connectors, or display-name resolution is not enabled for the organization.

```python
# body is the parsed JSON response
for row in body["data"]:
    label = row["connector_display_name"] or row["connector_name"]
    print(row["connector_name"], label, row["distinct_user_count"])
```

**4. Expect repeats.** Display names are not unique, and a connector's claude.ai usage can show up in a separate row whose `connector_name` is readable.

**5. Narrow by name if needed.** The filter `filter[]=connector_name:{value}` also matches opaque-id rows by their display name.

**6. Read the user count.** `distinct_user_count` is how many distinct users used the connector on the requested day. For a longer period, send `starting_date` instead of `date`. The endpoint then recomputes an exact distinct count across the window and never adds the daily values together.